The agent virtual machine is where Agent Skills live in the Skills architecture on Claude Platform. Each Skill exists there as a directory, inside a code execution environment that gives Claude filesystem access, bash commands and code execution. The machine offers Bash, Python and Node.js. Its file system holds the Skill directories, with examples such as `skills/bigquery/`, `skills/docx/`, `skills/nda-review/` and `skills/pdf/`.